Wider review is what separates a breaking or fundamental specification change from an additive one in the Model Context Protocol's Tasks and Events Working Group. Both kinds start with consensus in the group and go on to the Core Maintainers for approval, but only the breaking or fundamental kind adds that review. Expanding the group's scope also depends on the Core Maintainers, while approving a WG Member rests with WG Member sponsors.